User and assistant messages have no clear-at or output-config field in the beta types of the Claude API PHP and Ruby SDKs for API version `2026-10-21`. In Ruby, asking such a message for `clear_at` or `output_config` used to give `nil` and now ends in `NoMethodError`. In PHP, `clearAt` and `outputConfig` passed to `BetaMessageParam::with()` for those two roles are discarded. The one class that has these fields in both SDKs is the beta system message, `BetaSystemMessageParam`.